# Price Ladder: What Each Spending Step Bought on a 22-Million-Token Defect Search

Sorting configurations by cost shows where extra money raised quality. These figures come from Anthropic's internal defect-search benchmark on Claude Managed Agents, ten runs each, in October and November 2026. "Over" means an orchestrator at `high` effort delegating to subagents at their default effort. Claude Fable 5.2 ran before its release.

| Cost per run (USD) | Configuration | Mean F1 |
| --- | --- | --- |
| $25 | Claude Haiku 5.5 alone | 0.577 |
| $38 | Claude Opus 5.5 alone, `low` | 0.489 |
| $47 | Claude Opus 5.5 over Claude Haiku 5.5 | 0.677 |
| $85 | Claude Fable 5.2 over Claude Haiku 5.5 | 0.716 |
| $88 | Claude Fable 5.1 over Claude Haiku 5.5 | 0.687 |
| $103 | Claude Sonnet 5.5 alone | 0.760 |
| $139 | Claude Opus 5.5 over Claude Sonnet 5.5 | 0.831 |
| $200 | Claude Opus 5.5 alone, `medium` | 0.827 |
| $236 | Claude Opus 5.5 alone, `high` | 0.850 |
| $357 | Claude Fable 5.2 alone, `low` | 0.866 |
| $563 | Claude Fable 5.2 alone, `high` | 0.909 |

All three teams with Claude Haiku 5.5 subagents landed between Claude Haiku 5.5 alone and Claude Sonnet 5.5 alone. The $103 row is the least steady listed here: its runs ranged from 0.669 to 0.788, and the cause is not known.

The $139 pairing roughly matched Claude Opus 5.5 alone at `medium` for 31% less, and trailed it at `high` by 1.9 points for 41% less. Moving Claude Opus 5.5 alone from `medium` to `high` added 2.3 points, with `medium` costing 15% less. Above that, Claude Fable 5.2 led Claude Opus 5.5 at `high` by 1.6 points at `low` (1.5 times the cost) and by 5.9 points at `high` (2.4 times).